The OAuth 2.0 Dynamic Client Registration Protocol was deprecated as a client registration mechanism in revision 2026-07-28 of the Model Context Protocol (MCP) specification. Client ID Metadata Documents took its place as the preferred mechanism. Dynamic Client Registration was not removed: it remains available for backwards compatibility with authorization servers that do not support Client ID Metadata Documents.